An accountant at a freight company is reconciling what the business spent on calls, faxes and text messages. The office administrator beside him would also like the phone system's operation logs. They ask which requests return this data.

The Reports tag of the Zoom Phone API covers all of it. A tag is a named group of operations, and the Phone reference in the partner-built Zoom plugin (anthropics/knowledge-work-plugins) lists four under Reports, every one a GET:

```
GET /phone/reports/call_charges    GetCallChargesUsageReport
GET /phone/reports/fax_charges     Getfaxchargesusagereport
GET /phone/reports/sms_charges     GetSMSChargesUsageReport
GET /phone/reports/operationlogs   getPSOperationLogs
```

The accountant needs the first three: the call charges usage report, the fax charges usage report and the SMS/MMS charges usage report. The administrator needs the fourth, the operation logs report. Its path is written `operationlogs`, with no underscore, unlike the three charges paths.